**Claude Managed Agents: dropped `url` files stay dropped**

Claude Managed Agents handles a disabled **Allow images and PDFs by URL** setting by carrying on with less context. The session proceeds, but the agent no longer has any image or PDF that was supplied with a `url` source, even one delivered before an organization admin flipped the Claude Console switch. Turning the switch on again brings nothing back. To give the agent a lost file, the developer posts it once more in a new message.